**The Finance plugin for Claude**

The Finance plugin gives Claude a method for variance analysis, reconciliation, journal entries, and other close tasks before the user has written a single instruction. Each of those methods is a skill, meaning a written procedure Claude follows for one task. After the plugin has been added, its skills are available in any chat: type `/` followed by the skill's name. Teams can also customize the plugin so that its skills match their own process.